**Nested model access isn't working on a Claude Code self-hosted runner**

*Enabled `--nested-model-access`, but `claude -p` in one session can't reach the model. Where do I look?*

Search the runner's logs for this text:

```text
nested model access NOT OPENED
```

The self-hosted runner logs it, together with the reason, when it doesn't open nested model access for a session. Nested model access is the option that lets commands inside a session run `claude -p` and call the model as the session's owner. While checking, confirm its prerequisites: Claude Code v2.1.327 or later, and a `--nested-model-allow` list, which is required alongside it. Runner logs go to stdout and stderr, and `--log-file` mirrors them to a file. Self-hosted environments are in public beta on Team and Enterprise plans.